# How to approve or deny a tool call in Claude Managed Agents

Some tool calls in a Claude Managed Agents session (a Claude API beta) stay pending until the client decides on them. The reply that settles such a call is a `user.tool_confirmation` event.

**Step 1: Spot the request.** Look for an `agent.tool_use`, `agent.mcp_tool_use` or `agent.custom_tool_use` event whose `evaluated_permission` is `ask`. All three event types are answered with the same confirmation event.

**Step 2: Respond right away.** Answer when the tool-use event arrives. The `stop_reason.event_ids` field of a `session.status_idle` event can list the same id, but that event may show up much later or not at all, so it is a poor trigger.

**Step 3: Build the event.** Copy the tool-use event's id into `tool_use_id`, a string of 1 to 128 characters. Set `result` to `"allow"` or `"deny"`.

**Step 4: Explain a denial if it helps.** The optional `deny_message` carries context for the refusal and can run to 10,000 characters. It is permitted only when `result` is `"deny"`, so leave it out of approvals.

**Step 5: Send it.** Put the event in the `events` array of a request to `POST /v1/sessions/{session_id}/events`, with the session's id as the `session_id` path parameter.

A JSON body that approves a call:

```json
{
  "events": [
    {
      "type": "user.tool_confirmation",
      "tool_use_id": "<id of the tool-use event>",
      "result": "allow"
    }
  ]
}
```

A JSON body that refuses one and gives a reason:

```json
{
  "events": [
    {
      "type": "user.tool_confirmation",
      "tool_use_id": "<id of the tool-use event>",
      "result": "deny",
      "deny_message": "Use the staging branch instead of main."
    }
  ]
}
```